Going through a list of finalized Model Context Protocol (MCP) proposals, Ingrid, who runs a production MCP server, opened a ticket for each one to check whether her code needed updating. One entry was SEP-994, "Shared Communication Practices/Guidelines," created on 2025-07-17.

She can close that ticket without touching her server. SEP-994 is a Process-type proposal: it establishes new processes for how the MCP community communicates and documents decisions, and it does not affect existing protocol functionality. What it produced is a set of communication guidelines, published at https://modelcontextprotocol.io/community/communication. Ingrid should read that page when she wants to take part in the community, for example before filing a bug report or joining a longer discussion.